**Why clinical sites are monitored, and what a protocol says about it**

Anthropic's healthcare repository on GitHub contains a Claude Code skill, clinical-trial-protocol, that bundles an NIH/FDA protocol template for Phase 2 and 3 clinical trials. Section 10.1.7 of that template, Clinical Monitoring, gives site monitoring three purposes. It ensures that the rights and well-being of trial participants are protected. It ensures that reported trial data are accurate, complete and verifiable. It also ensures that the trial is conducted in compliance with the currently approved protocol and amendments, with International Conference on Harmonisation Good Clinical Practice (ICH GCP), and with applicable regulatory requirements.

To show how those purposes will be met, Section 10.1.7 asks for a general description of the monitoring. The writer states who will conduct it, its type, frequency and extent, who will be given monitoring reports, and whether independent audits of the monitoring will take place. This description may refer to a separate, detailed clinical monitoring plan (CMP).

Type, frequency and extent are three distinct dimensions, each illustrated with examples in the template. The type may be on-site or centralized. The frequency may be early, for initial assessment and training, or may run throughout the study. The extent may be comprehensive, meaning 100% data verification, or it may be a targeted or random review of certain data, meaning less than 100% verification.

Risk guides the plan. According to the template, a CMP ordinarily should focus on preventing or mitigating important and likely risks to critical data and processes, and a risk assessment is what identifies those risks.